**I've been maintaining our reporting scripts for a while, and I assumed that every cost and token endpoint in the Claude platform's organization Analytics API is Legacy. Have I got that wrong?**

Yes, the label covers only some of them. In the beta organization Analytics API on the Claude platform, four token-usage and cost report endpoints are marked Legacy:

```
GET /v1/organizations/analytics/usage_report
GET /v1/organizations/analytics/user_usage_report
GET /v1/organizations/analytics/cost_report
GET /v1/organizations/analytics/user_cost_report
```

In order, they return token usage over time, per-user token usage, cost in USD over time, and per-user cost in USD, each across a date range. Get Cost By Dimension, `GET /v1/organizations/analytics/cost`, carries no Legacy label; it returns USD cost across a date range, broken out by dimension.